**Q: As admin I configured `modelPicker`, yet users in the Claude Desktop Code tab see models I didn't put there. How do I restrict the list?**

Set `availableModels`. In a local session of the Code tab, the model picker lists the models available to each user's account and doesn't follow `modelPicker`.

`availableModels` is the key that limits those models. Model restrictions like it are enforced in Desktop's Claude Code sessions the same way as in the terminal CLI. You can leave `modelPicker` set, since it still applies in the terminal. It has a different result in the Code tab only because that tab replaces the terminal interface.